A Claude Code settings file is the place to set any LLM gateway that background agents must always route through. An LLM gateway is a proxy that an organization runs between Claude Code and the model provider. Exporting the gateway variables only in your shell is not enough for this case, since shell exports don't reliably reach background agents hosted by the supervisor.